Anthropic's most advanced cybersecurity model, by the company's own description on November 30, 2026, was Claude Mythos 5.2. That characterization came in the announcement that brought the model to AWS GovCloud (US) for U.S. public sector security teams. It is Anthropic's claim about its own models as of that date, and it concerns cybersecurity specifically.